**Claude Enterprise is required to rename RBAC Groups by API**

Before writing a script that renames RBAC Groups through the Claude API, confirm that the organization is a Claude Enterprise organization, because no other kind has access to the feature. The rename request goes to `POST /v1/organizations/rbac_groups/{rbac_group_id}`, the endpoint known as Update RBAC Group. It is part of the RBAC Groups API, and the Enterprise-only availability applies to that API as a whole, not just to this endpoint.